Catching a timed agent run that never opened a session on self-hosted Claude Managed Agents can be left to Prometheus. Set it up in this order:

1. Send the server's metrics to Prometheus.
2. From the release's archive, take `monitoring/prometheus-alerts.yaml` and load the rule named `CMAScheduledRunsMissed`.

After an alert, the `deployment_id` entry in the server's log shows which scheduled deployment missed its run.